An on-call engineer at a car-sharing startup gets a report from customers. When they leave a support conversation and try to come back to it, they cannot get in again. Starting a new conversation works normally.

The Contact Center Web preflight runbook in the partner-built Zoom plugin, from Anthropic's knowledge-work-plugins repository, lists this symptom in its fast decision tree for Zoom Contact Center integrations: "Rejoin/resume fails -> lifecycle callbacks or deep-link/scheme config mismatch."

He therefore has two places to look for a mismatch. One is the lifecycle callbacks, and the runbook separately says that iOS integrations should forward app lifecycle callbacks. The other is the deep-link or scheme configuration. The tree names invalid `entryId` or `apiKey` credentials under a different symptom, a UI that does not open, so he begins with the callbacks and the link configuration.